As a first event, `user.define_outcome` suits a Claude Managed Agents (beta) session that exists to produce one deliverable someone can check, such as a report, a pull request or another artifact. It replaces `user.message` at kickoff and supplies a rubric, a list of criteria that the harness running the session grades each iteration against while the agent revises. The two events are alternatives. A kickoff sent through `client.beta.sessions.events.send()` in the TypeScript SDK contains either `user.define_outcome` or `user.message`, and never both.